**$1 of free usage per day**

$1 of usage per day is the free allowance on the API budget that one scholarly-search connector for Claude draws on. The budget is the user's own, and anyone who needs more than the daily free amount can get it with prepaid usage or a plan. These terms apply to the OpenAlex connector, where access begins when the user signs in with a free OpenAlex account.